A polling loop for the Claude API's Message Batches API repeatedly fetches a batch of asynchronously processed requests until it is done. In the Anthropic Python SDK, each pass calls `retrieve`, exits when `processing_status` equals `"ended"`, and otherwise sleeps for 60 seconds. While the loop waits, `request_counts.processing` gives the number of requests still in progress.

```python
import time

while True:
    batch = client.messages.batches.retrieve(message_batch.id)
    if batch.processing_status == "ended":
        break
    print(f"Status: {batch.processing_status}, processing: {batch.request_counts.processing}")
    time.sleep(60)
```

`message_batch` is the object that `client.messages.batches.create(...)` returned.